A freelance developer has sketched a customer-support app for a client who uses Amazon's cloud. The design touches several services at once, and before picking a helper for Claude he wants to know whether a single add-on covers everything on his diagram.

He can compare the diagram with the AWS Core plugin in the Claude plugin marketplace. According to its listing, AWS Core includes skills for using these core AWS services: Lambda, API Gateway, Step Functions, ECS/Fargate, ECR, IAM, Amazon Bedrock with Knowledge Bases and Guardrails, and AWS Blocks. His sketch uses API Gateway, Lambda, IAM and Amazon Bedrock with Knowledge Bases, and all four are named there. Should the client later ask for Step Functions or ECS/Fargate, those are on the list as well. The plugin's page is claude.com/marketplace/plugins/aws-core.